Mei's company reaches Claude through Amazon Bedrock. After a friend described a swarm of cloud agents checking his branch for bugs, she typed the same command he used and watched the review happen right in her own session.

Nothing is broken on her machine. Her friend was using ultrareview, a research preview in Claude Code that runs as a cloud session on Anthropic's infrastructure and needs a claude.ai sign-in. Ultrareview isn't available on three providers: Amazon Bedrock, Google Cloud's Agent Platform and Microsoft Foundry. On any of them, this command still does something, just not the cloud review:

```text
/code-review ultra
```

Claude Code runs a local review in the session instead. What Mei saw was that local review, and a colleague using Claude Code through Microsoft Foundry or Google Cloud's Agent Platform would see the same behavior.